`custom_rules` is the block in the register of the ip-legal portfolio skill (Anthropic's claude-for-legal repository) that holds maintenance mechanics for jurisdictions the skill does not cover. It appears in `portfolio.yaml` like this:

```yaml
custom_rules:   # non-built-in jurisdictions captured manually
  []
```

The report surfaces assets in those jurisdictions as `agent_managed`. Their status is confirmed with the foreign associate, and the skill does not compute a date for them.